Developers who want to measure the quality of their prompts, and to build that measurement into workflows that use the Anthropic API, can follow a nine-lesson course from Anthropic. It teaches how to write production prompt evaluations. The material is published on GitHub in the anthropics/courses repository, inside the folder named `prompt_evaluations`, and the course's title is Prompt evaluations.